An on-call engineer gets an alert that says only "HTTP 400" from the service that fetches her organization's Claude project labels. She wants alerts that tell different failures apart.

List Project Tag Values in the Claude Admin API puts a specific code in `error.details.error_code` of the response body. Three codes apply to it:

- `cmek_key_disabled`, with HTTP status 400
- `tag_key_not_list`, with HTTP status 400
- `sandbox_egress_restricted`, with HTTP status 403

Two of them share status 400, so logging the status alone hides the cause. `tag_key_not_list` appears when the tag key's `allow_any_value` is `true`. The endpoint can also return the general HTTP errors that any method can, so her handler needs a fallback branch as well. The Admin API for project tags is in beta for eligible Claude Enterprise organizations.